Error handling for the Message Batches API happens per request. Each retrieved entry has a `result` field reporting `succeeded`, `errored`, `canceled` or `expired`, and an `errored` entry brings additional error information. Because a failing request does not disturb the processing of its neighbors, the rest of the batch proceeds normally. Good practice adds two things: regular monitoring of the batch's processing status and retry logic for the requests that failed.